Working with a campaign contact list in Zoom Contact Center and working with the contacts on that list need different OAuth scopes. An app that creates a list uses `contact_center:write:outbound_campaign_contactlist:admin`, and adding a contact to it takes `contact_center:write:outbound_campaign_contacts:admin`. Each side also has read, update and delete scopes, with read covering both get and list. The Zoom plugin's `skills/oauth/references/granular-scopes.md` in anthropics/knowledge-work-plugins names the list resource `outbound_campaign_contactlist` and the contact resource `outbound_campaign_contacts`.